**The `agent_type` field in Claude Code `SessionStart` input**

`agent_type` is one of the optional fields in the JSON input that Claude Code gives to `SessionStart` hooks, which run when a session starts or resumes. Its value is the agent name. The field is present when Claude Code is launched with the `--agent` flag:

```bash
claude --agent <name>
```